**SEP-1036 requirements for clients**

SEP-1036, the Model Context Protocol (MCP) proposal created 2025-07-22 with Final status, lists what clients must do when implementing URL mode elicitation, the mode that sends users to a URL for out-of-band interactions. Clients must:

- Use secure browser contexts that prevent inspection of user inputs
- Validate URLs for protection against Server-Side Request Forgery (SSRF)
- Obtain explicit user consent before opening URLs
- Clearly display target domains

Protocol changes made after finalization are not reflected in the proposal; the current specification is authoritative.